**Q: What does a "plugin" do in the Claude Marketplace?**

A plugin in the Claude Marketplace connects a team's apps, data and tools to Claude. The marketplace presents plugins as the way to add the apps, data and tools that teams use every day. The Gmail plugin, for example, drafts replies, summarizes threads and searches the inbox, and the Slack plugin sends messages, creates canvases and fetches Slack data. Adding plugins is one of three activities the marketplace is built around, alongside buying agents and products from partners and scaling with service partners.